Twelve rows of monthly revenue can stand in for 50,000 raw records when the totals are computed before the data goes into a dashboard file. Add ten rows of top products and a `kpis` block of headline figures, and the browser no longer has to aggregate the raw rows itself. This approach to large datasets is the pre-aggregation pattern recommended by the build-dashboard skill in the data plugin of Anthropic's knowledge-work-plugins repository, which marks embedding the raw array as "DON'T" and embedding an object like the one below as "DO".

```javascript
const CHART_DATA = {
    monthly_revenue: [
        { month: '2024-01', revenue: 150000, orders: 1200 },
        { month: '2024-02', revenue: 165000, orders: 1350 },
        // ... 12 rows instead of 50,000
    ],
    top_products: [
        { product: 'Widget A', revenue: 45000 },
        // ... 10 rows
    ],
    kpis: {
        total_revenue: 1980000,
        total_orders: 15600,
        avg_order_value: 127,
    }
};
```